The 400 errors are gone from a spreadsheet analysis assistant on `claude-opus-5-5`, yet its developer notices higher costs in the repaired chats. He had silenced the Claude API message about a thinking block "bound to a different conversation" by setting `thinking.block_binding.prefix_mismatch_behavior` to `"drop_block"` with the beta header `anthropic-beta: thinking-binding-controls-2026-08-01`.

That preserved thinking setting drops thinking invalidated by a change to earlier content, and dropping can cost more in two ways. Claude Opus 5.5 can spend more output tokens working out reasoning that it can no longer read. Dropping also invalidates the prompt cache from the first dropped block onward. Output quality and latency can be affected as well.

The response's `input_transformations` array lists each dropped block, which shows him where the loss began. His long-term fix is to make the code append-only, sending updates at the end of the conversation.